A seed company joined an early trial to let Claude query its germination records, and the original Docker Compose file is still running. A developer plans to bump the image versions and move on.

That won't work for this tunnel. In **Organization settings > Tunnels** for Claude Enterprise, the banner "This is a beta tunnel" marks an MCP tunnel on Helm chart 2 or earlier, or on the research preview's Docker Compose file. It can't be upgraded in place, so it is replaced with a new tunnel, and the old one is kept working until then.

The developer should choose the path by the banner or token, not by the **Beta** badge. The same holds for pages showing "Use connect tokens for this tunnel" or a **Beta token**. Before replacing anything, the developer goes through the research preview upgrade checks on access, keys, allowlist and token.